A company lawyer gets a call on Monday morning: an employee has filed a harassment complaint against a manager in the Austin office. She needs to capture the basic facts, work out which records to gather, and keep one running record of the inquiry.

The `investigation-open` skill covers that first step. It belongs to the Employment Counsel plugin (`employment-legal`) in Anthropic's GitHub repository anthropics/claude-for-legal, and it opens a new internal investigation matter. It does three things: it runs intake, it generates the sources checklist, and it creates the persistent investigation log.

She can start it like this:

```
/employment-legal:investigation-open
Harassment complaint filed against a manager in the Austin office.
```

As with every output of the plugin, what it produces is a draft for attorney review, so she still verifies and decides.